**A colleague told me calls to set a plugin's installation setting fail unless you include the `ce-plugins-2026-09-01` beta header. Is that header mandatory?**

It is optional. Set Plugin Installation Setting, in the Claude Enterprise Plugins API, accepts `anthropic-beta: ce-plugins-2026-09-01` but does not require it. If you leave that header off, the request must include `anthropic-version` instead. This call omits the beta header and sends the version header:

```bash
curl https://api.anthropic.com/v1/organizations/plugins/$PLUGIN_ID/installation_settings/$TARGET \
    -H 'Content-Type: application/json' \
    -H 'anthropic-version: 2026-10-21' \
    -H "Authorization: Bearer $ANTHROPIC_API_KEY" \
    -d '{"installation_preference": "required"}'
```